**Q: How do I find the full size of a paginated Grep result in the TypeScript Agent SDK?**

The field depends on the mode of the search. `GrepOutput`, the result type of the `Grep` tool, has two optional pre-pagination totals:

* `totalFiles` is the total number of results before pagination in `files_with_matches` mode. It requires Claude Code v2.1.208 or later.
* `totalLines` is the total number of lines before pagination in `content` mode. It requires Claude Code v2.1.210 or later.

The minimum versions differ, so an app that reads both fields needs v2.1.210 or later.

```typescript
function fullSize(out: {
  mode?: "content" | "files_with_matches" | "count";
  totalFiles?: number;
  totalLines?: number;
}) {
  if (out.mode === "files_with_matches") return out.totalFiles;
  if (out.mode === "content") return out.totalLines;
  return undefined;
}
```